**How to prepare an HPC account for Nextflow with Singularity**

For HPC (high-performance computing) systems, the nextflow-development skill in Anthropic's bio-research plugin sets up Singularity, a container tool. These steps come from the skill's installation guide and assume the Nextflow binary has already been moved to `~/bin/`.

1. Install Singularity by one of two routes. On Ubuntu/Debian, run `sudo apt-get install singularity-container`. With conda, run `conda install -c conda-forge singularity`.

2. Configure the Singularity cache. The variable NXF_SINGULARITY_CACHEDIR holds the cache location, which the guide sets to `$HOME/.singularity/cache`. Create the directory, then append the same export line to the shell configuration file `~/.bashrc`:

```bash
export NXF_SINGULARITY_CACHEDIR="$HOME/.singularity/cache"
mkdir -p $NXF_SINGULARITY_CACHEDIR
echo 'export NXF_SINGULARITY_CACHEDIR="$HOME/.singularity/cache"' >> ~/.bashrc
```

3. Edit the same file if Nextflow is not found. The guide's fix for that problem adds `~/bin` to PATH in `~/.bashrc` and reloads it:

```bash
echo 'export PATH="$HOME/bin:$PATH"' >> ~/.bashrc
source ~/.bashrc
```

4. Add the nf-core tools if they are wanted. The guide marks them as optional and installs them with `pip install nf-core`. It names three useful commands: `nf-core list` shows the available pipelines, `nf-core launch rnaseq` offers interactive parameter selection for the rnaseq pipeline, and `nf-core download rnaseq -r 3.14.0` downloads that pipeline for offline use.

Steps 2 and 3 both write to `~/.bashrc`, one line for the cache variable and one for PATH.